**What `StrictHostKeyChecking yes` looks like to a Claude Desktop user**

`StrictHostKeyChecking yes` makes `ssh` refuse any host whose key it can't verify, wherever the setting applies. In Claude Desktop, with the device's OpenSSH client making the connection for an SSH remote session, the refusal shows up as a "Couldn't connect to" message. The more specific reason, "SSH host key verification failed", is found under **View details**.